**How Python diagnostics reach Claude in Claude Code**

Opening a Python file is enough to start one marketplace plugin's language server, provided that the plugin has already been installed. Its marketplace entry, which specifies no model version, says that Claude draws on the resulting diagnostics to spot type errors and to make its code suggestions more accurate. Those diagnostics come from Pyright, Microsoft's static type checker for Python, and the plugin with this automatic activation is Pyright LSP.